`ANTHROPIC_WORKSPACE_ID` sets the workspace scope of a token minted through Workload Identity Federation on Claude Platform. The Anthropic SDK reads the variable, and the token exchange, which trades an identity provider's JWT for a short-lived Anthropic token, scopes the result to the `wrkspc_...` workspace named there. The scope is fixed by that exchange. Moving to a different workspace therefore requires a new exchange.